# How to keep a user's Code session history in Claude Desktop on 3P

Claude Desktop on third-party (3P) deletes idle sessions under its retention keys: `chatSessionRetentionDays`, `taskSessionRetentionDays` (earlier name `coworkSessionRetentionDays`) and `codeSessionRetentionDays`. Changing those keys to keep some users' sessions, for example under a legal hold, doesn't stop Claude Code's own cleanup.

**What that cleanup removes.** Claude Code deletes some of its older files, such as checkpoints and large tool outputs. If Claude Code managed settings set `cleanupPeriodDays`, it also deletes Code session conversations older than that many days. Other settings can give those conversations an age limit too, such as `desktopSessionCleanupPeriodDays` in user or managed settings.

**Steps.** Prepare all of these changes and deploy them together.

1. Set `cleanupPeriodDays` to `36500` in the Claude Code managed settings on the users' devices.
2. Set the same value on each SSH host or WSL distribution where they run Code sessions.
3. If their Code sessions get server-managed settings or a Claude apps gateway's `code` settings, set it there too.
4. Where a device, host or distribution has no Claude Code managed settings yet, add `parentSettingsBehavior` with the value `"merge"` to the settings you create. Claude Code then still applies the managed policy that Claude Desktop supplies.
5. If developers on those devices sign in to the Enterprise Admin Console from Claude Code, add `forceLoginOrgUUID` with your organization's ID. Otherwise Claude Code ignores your console settings on those devices.

**Result.** Claude Code keeps the conversations, checkpoints and large tool outputs of those users' sessions. Deletions by the users themselves continue: they can still delete their own sessions, for example from the sidebar.